`BucketName`, `BucketRegion` and `KeyArn` are outputs of the CloudFormation stack that sets up a customer-held Amazon S3 bucket for Enterprise Frontier Safeguards (EFS) on Claude Platform. `BucketName` returns the bucket, `BucketRegion` returns the region of both the bucket and its key, and `KeyArn` returns the ARN of the AWS KMS key that encrypts the bucket. A fourth output, `TemplateVersion`, reports the version of the file and has the value `"2"`. The copy of the template that Anthropic publishes is for review only. The customer runs only the file from the **Connect storage** dialog box.

```yaml
BucketRegion:
  Description: The region of the bucket and key.
  Value:
    Ref: AWS::Region
```